**Lecture notes: domain lists as branches of a name tree**

Picture hostnames as a tree that grows from right to left: `com`, then `example.com`, then `docs.example.com` and `api.example.com`. In Claude Managed Agents (beta header `managed-agents-2026-04-01`), the `web_search` and `web_fetch` tools can each carry a domain list, either `allowed_domains` or `blocked_domains`. Every entry in such a list selects one node of the tree and everything beneath it.

*Coverage runs downward only.* The entry `example.com` matches that host and all its subdomains, including `docs.example.com`. The entry `docs.example.com` reaches neither up to `example.com` nor sideways to `api.example.com`. Letter case plays no part, since hostnames are compared without regard to case.

*The `www` node is not special.* It hangs below the bare domain like any other subdomain, so `www.example.com` leaves `example.com` unmatched. Writing `example.com` takes in both. The two names are distinct domains, which means a list containing both does not break the rule against duplicates.

*The top of the tree cannot be selected.* An entry must be a registrable domain name or a subdomain of one. A bare top-level domain or registry suffix, such as `com`, `co.uk` or `gov.uk`, is refused, and a full name like `example.co.uk` is needed in its place.

*The number of branches is bounded.* One list holds from 1 to 64 domains, each from 1 to 255 characters, and no domain may appear twice. Selecting zero branches with `[]` is treated as ambiguous and produces a 400 `invalid_request_error`. A tool that should have no restriction of its own omits the field or sends `null`.

Because a parent covers its children, ten subdomains of one site can occupy a single slot out of the 64, provided that matching every other subdomain of that site is acceptable too.